Hourly is too often and daily is too rare for Dmitri, who wants Claude to triage new bug reports in his open-source library every two hours. The frequency menu offers nothing in between.

Claude Code cloud scheduled tasks, saved prompts that run automatically in the cloud (research preview; Pro, Max, Ultra, Team and Enterprise plans), accept a cron expression for a cadence that the presets lack. On the web, Dmitri creates the task first, then opens its edit dialog, selects **Custom** and enters the expression for every two hours:

```text
0 */2 * * *
```

From the Claude Code CLI he can set it with `/schedule update` instead. One limit applies if he later wants faster triage: expressions that run more often than once per hour are rejected. A five-field expression such as this one is read in UTC.